With a team demo starting in fifteen minutes, Kwame wonders whether he can run a complete quality check on his document-search prototype first, or whether it will still be grinding away when people arrive.

He is following the Claude Cookbook's retrieval augmented generation (RAG) guide, published July 2, 2024, which gives a rough sense of scale. In its recorded run, the full end-to-end evaluation of the Level 2 summary indexing pipeline covered 100 questions in about 8 minutes 37 seconds, or roughly 5 seconds per question. That run used Claude 3 Haiku to generate answers and Claude 3.5 Sonnet to judge them, so the timing describes those models only. Running the evaluations in full can also hit rate limits, depending on usage tier, and skipping the full end-to-end evaluation is an option for conserving tokens.